**The `/btw` command in Claude Code**

`/btw` is the Claude Code command to use for a question about something already in your conversation. It fits that need better than a subagent, which is an assistant that handles a delegated task in its own context window. The command has two properties to keep in mind: it has no tool access, and its answer isn't added to history.

```text
/btw
```